**Three sensitive values and where they go**

Running Claude apps gateway on AWS for Claude Code users involves three sensitive values. One is the URL of the Postgres database that stores session state. Another is the client secret for OpenID Connect (OIDC) sign-in against the corporate identity provider. The third is the key for signing JWTs. In the AWS example deployment, each of these is stored as a secret in AWS Secrets Manager, from which the gateway reads it.